Attack patterns and unsafe behavior that never show up in controlled tests were what Anthropic hoped to uncover from real-world browser use. The company said in August 2025 that such examples would serve two layers of defense: its models would be taught to recognize the attacks and account for related behaviors, and safety classifiers would catch whatever the model missed. Both the underlying models and the classifiers for prompt injection (malicious instructions hidden in websites, emails, or documents) were to be refined using insights from the Claude in Chrome pilot.